**EFS steps under Legacy ZDR**

Organizations with a Legacy Zero Data Retention (ZDR) arrangement set up Enterprise Frontier Safeguards (beta) on Claude Platform on AWS in this order:

1. Add the bucket and confirm it passes **Test setup**.
2. Create the workspace on the Workspaces page, selecting the **Enterprise Frontier Safeguards** card and the bucket under both storage settings.
3. Optionally create and register your own key, then attach it on the workspace's Data retention page.
4. Check the setup.

Contact your Anthropic account team if the card or bucket can't be selected, or if workspace creation doesn't finish.